Two colleagues at a marketing agency compare screens. One of Hana's connected tools opens its whole site inside Claude, and she edits there while Claude makes other changes on request. Dev connected a different tool, sees only a smaller view, and asks why his does less.

Both are using interactive connectors, the Claude connectors that show live apps in a conversation. Some interactive connectors can open a tool's site in Claude, where the user makes changes directly or asks Claude to make them. Each connector's developer chooses which views and actions to support, so what appears varies by connector, and Dev's tool may simply not support opening its site. His account and device matter too: full-site views are rolling out on the web and in Claude Desktop to accounts with the new Claude experience, and they aren't available on Claude Mobile yet.